Claude Fable 5.2 (`claude-fable-5-2`) has a context window of 1M tokens. Its maximum output is 128K tokens, a limit that applies to the synchronous Messages API. For input, the model accepts both text and images, and what it produces is text. A request can therefore pair an image with a written question about it, and Claude Fable 5.2 answers in text.